**Choosing a SpecSheriff skill for the task at hand**

The SpecSheriff plugin in the Claude marketplace divides its work among several skills. This guide covers four of them and the situations that call for each. In SpecSheriff, the specification is written and changed in nodes, and it has owners.

*Are you about to write or change a node of the specification?* Load `spec` first. It holds the guidelines on how the project's specification is kept and implemented, and the plugin's listing names this situation as one of the cases for loading it.

*Has a node been drafted or changed?* Use `spec-review`, which is meant for use whenever that happens, among other cases. It explains how to work on the specification with its owners: draft a node, show it, and get it approved. The work proceeds one node at a time.

*Does the matter concern the approval status, the strict flag or the extensions of the guidelines that the project has chosen?* Those belong to `spec-settings`, which both shows and changes them. They are settings that only an owner of the specification changes.

*Do you suspect that the SpecSheriff tools have stopped checking the repository?* Turn to `spec-doctor`. It checks how the repository is set up for SpecSheriff and reviews, with the user, the instruction files that the repository keeps for agents. This suspicion is one case for using the skill rather than the only one.